**Q: I'm about to edit the code in `bedrock_entrypoint.py` that assembles JSON text in the Long-Horizon Coding Agent Demo. Anything that has bitten people there before?**

Watch the curly braces. The onboarding guide for Anthropic's archived riv2025-long-horizon-coding-agent-demo repository notes that when `bedrock_entrypoint.py` constructs JSON strings inside Python f-strings, curly braces must be double-escaped. An opening brace that belongs to the JSON is written as `{{`, and a closing one is written as `}}`. The guide includes this among its "Gotchas & Tribal Knowledge", states "This has caused bugs", and asks developers to be careful when modifying that file.